**Where do shell environment variables rank against settings files in Claude Code? I figured they always win.**

They have no fixed rank. Claude Code's precedence stack (managed, command line, project local, shared project, user) doesn't include environment variables as a level. When a behavior has both a shell variable and a settings key, the winner is decided for that particular pair.

The `model` key shows both outcomes. `ANTHROPIC_MODEL`, exported in your shell, applies over the `model` key from any file. `ANTHROPIC_DEFAULT_MODEL` applies only when no file sets `model`. So if `~/.claude/settings.json` sets `model`, exporting the first variable takes effect over it and exporting the second does not.

An `env` block inside a settings file is different: it's an ordinary key that follows the stack.